**Worked example: five setting edits under Claude Tag read-only mode**

A Claude Enterprise organization uses the beta Claude Tag API and has read-only mode on, so claude.ai and Slack refuse some manual changes. The setting rules reach channels, group direct messages, workspaces, and the Slack defaults, which is the name for Claude Tag's **Slack** page in claude.ai. Over a week, people try the following edits.

**1. Dana edits `instructions` on a channel in claude.ai.** The edit is refused. Manual changes to `instructions` or `model` have a single exception: a change made in Slack on a group direct message.

**2. Omar changes `model` from Slack on a group direct message.** This fits the exception and is allowed. If the API had set `model` there earlier, Omar's edit can replace it, because whichever change comes later wins.

**3. Priya changes the environment (`environment_id`) on a channel, with no self-hosted runner pool involved.** The change is refused. Had she been starting or stopping the use of a self-hosted runner pool, it would have gone through.

**4. Lee tries to turn Claude off for a workspace.** Changes to `enabled` are refused, as are changes to the guest policy (`guest_policy`).

**5. Sam needs to change `guest_policy` on the Slack defaults.** claude.ai refuses, and the API offers no way to make a refused setting change on the Slack defaults in either state of the mode. An organization owner must turn read-only mode off first. The same requirement applies to disconnecting a workspace or Enterprise Grid and to attaching a Bundle (a package of access for Claude) to a group direct message.

While the mode is off for Sam's change, people can replace any setting or Bundle attachment, including ones that the API set.